Calling `handle_item` on a claimed work item in a Claude Managed Agents self-hosted worker takes care of two chores beyond servicing the session. It force-stops the item itself, which is why the work poller feeding it is configured with `auto_stop=False`. It also skips work items that are not sessions, so a drain loop (one that claims items until the queue is empty) needs no check on `work.data.type`. The loop body in Python can therefore be a single awaited `handle_item` call for each item the poller yields.